**Q: Two odd things on my Claude Managed Agents dashboard: a paused deployment still lists upcoming runs, and an active one started a few seconds after its listed time. Are the timestamps unreliable?**

Both observations match how `schedule.upcoming_runs_at` works in the Claude Managed Agents beta. The field lists up to 5 timestamps of upcoming cron occurrences. It is non-empty for active deployments and for paused ones too, where it shows what the schedule would do if the deployment were unpaused. It becomes empty once the deployment is archived, meaning `archived_at` is set.

The late start comes from jitter. Each fire is offset by a small per-schedule amount, so a run begins at or shortly after its listed time. A populated list doesn't prove that runs will fire, so read `status` alongside it.